**Surely activity is logged in the background and the Compliance API toggle only hides it?**

That assumption is wrong on Claude Models on Google Cloud (Anthropic managed). While the Compliance API is off, it records no activity events at all, and events from that period can't be recovered afterward. Turning it on later doesn't fill the gap.

The setting belongs to the Anthropic organization that your Google Cloud setup created. To change it:

1. Open the Claude Console.
2. Go to the Compliance page at `platform.claude.com/data-controls/compliance`.
3. Use the **Compliance API** toggle.

If you want events recorded from a given date, the toggle has to be on by then.